To hide it from users, a developer of a genealogy research helper is designing a proxy so that the app's identifier never shows up when an archive is sent off to approve paying for its own Claude usage.

The proxy isn't needed. With Linked billing, in beta, the product is registered as an OAuth app, and that app's client ID is public. It begins with `clid_` and can be copied from the top of the app's page in the Claude Console.

The ID travels on every request to `auth.claude.com`, Anthropic's authorization server, and that includes the redirect that takes a customer to the approval page. Proof that a request really comes from the app is handled separately, by a client assertion, a short-lived JWT from the developer's identity provider.